"If the assistant decides to show the final cart, can it take a customer's money?" The owner of an online bicycle shop puts this question to the contractor who is building her store's assistant on Anthropic's anthropics/commerce-agents repo.

For that step the answer is no. The shopping agent in the repo has a built-in presentation component named `checkout`. A presentation component is a tool that the model calls to put something on the customer's screen, and this one renders the cart and charges nothing.

The contractor can show her where it lives: `shopping_agent/enrichment.py`, beside the other shopping components such as `present_products` and `present_order_status`. He can also explain that the figures displayed come from the server, which joins them from records that tools returned during the session, so the frontend never renders a value written by the model.